**Design capability in Claude Enterprise custom roles**

Design is a custom role capability on Claude Enterprise plans, listed under Artifacts. It gives members the ability to create designs with Claude Design in two places: in conversations and in the Artifacts tab. Withholding it removes creation only. Members without Design can still open designs shared with them, comment on those designs, and use them. As with other capabilities, a custom role can grant it only when the feature is enabled at the organization level.